An "incorrect" verdict from the Claude 3.5 Sonnet judge in the Claude Cookbook guide "Retrieval augmented generation" (July 2, 2024) could follow from either of two faults in the recorded run. The first was leaving out a critical piece of the reference answer, as when an answer about chain-of-thought prompting discussed latency but never asked whether the task needed in-depth thinking. The second was directly contradicting the reference. One answer from Claude 3 Haiku said rate limits were shown in the "Plans and Billing section", while the reference named the "Rate Limits tab" of the Developer Console, so the judge failed it.